**`speed: "fast"` when you retry on another model**

`speed: "fast"` requests fast mode. In your own retry of a refused Claude request, the setting stays only if you have fast mode on the fallback model, the one now receiving the request. Otherwise delete this line before sending:

```json
"speed": "fast"
```

Having fast mode on the model that declined isn't the condition. The fallback model validates the retry like any request.